In a comic-shop assistant, the turn with the back-issue search disappears whenever the developer bumps the output limit mid-conversation. Only one number changed, so the missing result looks like a bug.

It's the defined behavior of the TypeScript tool runner (beta) in the Claude SDK. `runner.params` exposes the current request parameters, and `setMessagesParams()` replaces them. Calling `setMessagesParams()` or `pushMessages()` inside the loop tells the runner that you are managing state. The assistant message and tool result from that iteration are dropped, and the next request goes out with your state. A call this small is enough:

```typescript
runner.setMessagesParams((params) => ({ ...params, max_tokens: 2048 }));
```

Dropping the turn is useful for retries. When the turn should count, add the assistant message and a tool result yourself. Make such calls conditionally and set `max_iterations`, so the loop can still end.